Sub-processors are the vendors that Anthropic uses for cloud hosting, support, billing and similar services, and Anthropic publishes a list of them. Changes are posted to the Anthropic Trust Center. Under its Data Processing Addendum, Anthropic gives advance notice of new sub-processors. An organization on a Claude Team or Enterprise plan can subscribe to the Trust Center news feed.